Guided creation is a governance posture for Claude skills in which people create skills freely, but promotion of a skill to the org level goes through a review. Anthropic considers it the best balance for most teams. To prevent duplicate or low-quality skills, organizations should also namespace skills by department, run quarterly curation reviews, and use the champion model, in which internal power users build and maintain skills and plugins for their own teams.